A data analyst has just joined a company whose invoicing app has collected tracking calls from years of different developers. Nobody can tell her which events exist, and she has to propose what the tracking should look like.

Two consecutive skills in the Product Tracking Skills plugin, listed in the Claude plugin marketplace, fit her task. She runs /product-tracking-audit-current-tracking to inventory what is already instrumented. She then runs /product-tracking-design-tracking-plan, which produces what the listing calls "an opinionated tracking plan with explicit deltas", where deltas are the changes to be made. In the plugin's lifecycle, the audit comes after /product-tracking-model-product and before the design step, so she has the inventory of existing events in hand when the plan is produced.